**The reuse number fell in the middle of a conversation**

Olga monitors a home-renovation advice app built on the Messages API. Her logs show the amount of reused text climbing turn after turn, then suddenly dropping. The number is `cache_read_input_tokens`, the count in the response's `usage` field of tokens read from the prompt cache.

When it is lower than on the previous turn, one of three things usually happened:

1. An earlier message changed. The API reads from the cache only when earlier messages match exactly.
2. More than five minutes passed between requests, so the cache expired.
3. One request added 20 or more content blocks. The API looks for cached text only among the last 20 blocks, and each document is one block.

Olga checks those in turn. The fixes are resending messages unchanged, adding `"ttl": "1h"` to `cache_control`, and adding a second `cache_control` to an earlier message.